Hana's ticket-tagging pipeline makes dozens of tiny Claude API calls per ticket, each returning a word or two. A colleague who sped up a report-writing tool by paying for quicker Opus 5.5 output suggests that she do the same.

The colleague used fast mode, which runs Opus 5.5 with a faster inference configuration at twice the standard price. It fits when two conditions hold: the saved seconds are worth that doubled price, and the task needs Opus-5.5-level intelligence.

For Hana it might not be worth it. Fast mode's gain is mostly in output tokens per second, the rate at which a response is generated once it starts, rather than in time to first token, the wait before any response appears. A task made of many short calls has little output to accelerate. She should measure fast mode on her pipeline before committing, and ask whether tagging needs Opus 5.5 at all.